**Q: A finished Claude Managed Agents run goes back to `idle`, not `terminated`. Do I have that right?**

That's right. A session has four statuses: `idle`, `running`, `rescheduling` and `terminated`. `idle` means waiting. Sessions created without `initial_events` (events included in the create call) start there, and a run that finishes returns there. `terminated` means the session hit an unrecoverable error or was archived.

Read the current value from `.status` in the response to `GET /v1/sessions/$SESSION_ID`. Archiving is a `POST` to the session's `/archive` path, and it is not allowed while the session is running. Interrupt the run first by sending this event, then archive:

```json
{"type":"user.interrupt"}
```